# Troubleshooting: "I updated my Managed Agents agent and nothing changed"

**Product:** Claude Managed Agents (beta), multiagent sessions.

**Symptom:** A call to `agents.update()` succeeded, yet the work still follows the old configuration.

**Background:** An update that changes an agent keeps the agent ID and adds a new version under it. Anything tied to an earlier version is unaffected, which gives three likely causes.

**Cause 1: the test ran in an older session.** A session holds on to the version it was created with. Test in a fresh session, because new sessions that pin no version pick up the new one.

**Cause 2: the application pins a version.** Fresh sessions still behave the old way when the code that creates them names a specific agent version. Find that version in the code and change it to the one the update produced.

**Cause 3: the updated agent is used through another agent's list.** A coordinator, the agent that delegates to others in a session, can name agents in `subagents.predefined_agents` or `workflows.predefined_agents`. Updating a listed agent leaves its entry at the version listed. The entry moves only when the coordinator itself is updated with the list sent again, and the entry in it names the new version or no version.

**Example with causes stacked:** A reviewer agent is listed by a coordinator, and the application pins the coordinator's version. Changing the reviewer takes three edits: update the reviewer, update the coordinator while resending its list, and change the pinned coordinator version in the code. A session created after those edits uses the new reviewer.